Dev, a high school band director, has heard that Claude can work with the email and calendar apps on his Android phone. He has been hunting for a special command that would make it happen and hasn't found one.

With Claude on Android, the offer comes from Claude itself. When Claude determines that one of its Android app features would be helpful, such as drafting a message, composing an email or handling a calendar event, it automatically offers to help. The offer appears as a card or prompt within the conversation, and Dev reviews it and takes the action from there.

He can write, for example, "Draft an email to the band parents about the new rehearsal time." Claude shows a preview, and tapping the message card opens his email app with the content pre-filled. Using Claude with Android apps is supported on all Claude plans.